`customer_type` takes one of two values in the Claude Code Analytics API, the Admin API endpoint for daily Claude Code metrics:

```json
"customer_type": "api"
```

```json
"customer_type": "subscription"
```

Both kinds of record describe usage authenticated against your Claude Console organization. The second value is therefore no sign that claude.ai subscription-plan usage is being reported. Sign-ins with plans such as Pro, Max, Team, or Enterprise are attributed to a claude.ai organization and are not returned.